Marta runs engineering for a small logistics startup and wants Claude to take over some repetitive chores on GitHub. She would rather adapt a proven workflow than write one from a blank file. The place to start is `docs/solutions.md`, titled "Solutions & Use Cases", in the GitHub repository anthropics/claude-code-action. It documents Claude Code Action, a general-purpose Claude Code action for GitHub pull requests and issues that can answer questions and implement code changes.

The guide describes its contents as complete, ready-to-use solutions for common automation scenarios. Each solution includes working examples, configuration details and expected outcomes. For automatic pull request review, for instance, Marta finds a note on when to use it, a full YAML workflow, a list of key configuration points and a description of what Claude will post. She can compare that expected outcome with her goal before copying anything.